A shopping comparison assistant on the Claude API uses web search alongside its own price database function. After running the function, the app returns the output and appends a line saying "Keep the answer short." The request fails with an error containing `was found without a corresponding ... block`. The tool definitions are unchanged, and the previous `stop_reason` was `tool_use`.

Here a server tool is still waiting to run, meaning its `server_tool_use` or `mcp_tool_use` block has no result block. When the error message does not report a missing tool definition and the prior stop was `tool_use`, the cause is content placed after the `tool_result` blocks in the user message. The appended line is that content.

While the server tool waits, send only `tool_result` blocks, one for each client `tool_use` block, such as the price database call. The extra line must come out.